**`quickdesign meta publish` creates everything PAUSED**

`quickdesign meta publish`, a command in the QuickDesign CLI, creates the campaign, the ad set and every ad on Meta with status=PAUSED. No ad delivers and no budget is spent until the user activates the campaign in Meta Ads Manager. The QuickDesign skill tells Claude to say this to the user after every publish, for two reasons: it reassures the user, and activation is a required manual step that only happens in Ads Manager.